# How to save an agent conversation as a Claude eval trace

An eval runner following the `/claude-api build-eval` layout leaves three kinds of output after a run. Scores go in `results.jsonl`, one JSON object per case. Attempts that failed before yielding anything scorable go in the `errors.jsonl` sidecar. The full conversation for each case and repetition goes in `traces/<id>_rep<k>.json`, which these steps produce.

1. Make the file a JSON list of turns. Each turn has `role` and `content`, and may add `thinking`, `name` or `attachments`.
2. Use one of five roles: `system`, `user`, `assistant`, `tool_call` or `tool_result`.
3. Give every tool call a separate `tool_call` entry, with the tool in `name` and the pretty-printed arguments in `content`.
4. Write each tool's output as a `tool_result` entry.
5. Attach extended thinking to the assistant or `tool_call` turn that came right after it, in the optional `thinking` field.

A library assistant with its own `find_book` tool would produce:

```json
[
  {"role": "system", "content": "You help patrons find books."},
  {"role": "user", "content": "Is Middlemarch available?"},
  {"role": "tool_call", "name": "find_book",
   "content": "{\n  \"title\": \"Middlemarch\"\n}",
   "thinking": "Check the catalog first."},
  {"role": "tool_result", "content": "{\"copies\": 2}"},
  {"role": "assistant", "content": "Yes, two copies are available."}
]
```

The matching `results.jsonl` row can summarize this activity in perf keys. The report's full viewer reads `latency_s`, `tool_calls`, `web_searches` and `usage: {input_tokens, output_tokens, cache_read_input_tokens, cache_creation_input_tokens}` by exact name and shows them as default columns, so this case records `"tool_calls": 1`. A key spelled `num_tools` would not fill that column. Since the library flow tracks no web searches, a `perf_fields` list in the flow's `_state.json` can declare the fields actually measured and keep zeros out of the table.